**When the other side sends the contract back covered in red**

An hour before a call, a startup founder receives her licensing agreement back from the customer's lawyers with dozens of tracked changes. Some fix commas and some may shift real risk, and she needs to know which deserve the call's time.

Claude for Word, the Word add-in on Pro, Max, Team, and Enterprise plans, can summarize counterparty redlines, the tracked changes that the other party made. With the returned document open, Claude reads those revisions and summarizes what changed. She can ask it to group the changes by severity or to flag the ones worth pushing back on.

Two prompts suit her situation: "Summarize what the other side changed and flag anything that's worth discussing" and "Which of these redlines are dealbreakers?"